An engineering manager named Tomás notices that nobody on his team asks for help in the same words. One person mentions a sprint, another wants tickets made, and he would like his Claude skill for Linear to load in each case.

The place to handle this is the skill's `description`, a field in the YAML frontmatter at the top of `SKILL.md` that Claude uses to decide whether to load the skill. Anthropic's "The Complete Guide to Building Skills for Claude" shows a Linear sample as a good description because it includes trigger phrases:

```yaml
description: Manages Linear project workflows including sprint planning, task creation, and status tracking. Use when user mentions "sprint", "Linear tasks", "project planning", or asks to "create tickets".
```

The opening sentence covers the work: sprint planning, task creation and status tracking. The "Use when" clause then quotes the words that users are likely to type.